The WorkOS plugin in the Claude marketplace includes two skills. One is called `workos` and the other `workos-widgets`. The `workos` skill handles new AuthKit setups and questions about WorkOS docs URLs, terms, and dashboard fields, while `workos-widgets` is meant for implementing, embedding, or debugging a WorkOS Widget.